In a non-interactive shell nobody can answer the prompt that Claude Code shows before running a plugin entry's header-generating command, the `headersHelper`. There are two ways to give acceptance to `claude plugin install` or `claude plugin update` up front. To approve only a command already inspected, do a run with `--json`, note the `sha256` it reports, and pass that value with `--accept-command`. To approve the entry's command without tying it to an earlier run, pass `--yes`.